Retrieving chats, deleting chats and reading an Enterprise activity feed are all handled by one Anthropic interface, the Compliance API. A platform team working through the rough rollout sequence in Claude Academy's AI-native SDLC playbook meets it near the end, as the thirteenth of fourteen topics, following OpenTelemetry monitoring for Claude Code and the analytics dashboard.